Nothing is failing in a sports betting odds explainer, yet its July invoice is smaller than forecast and replies feel slower. The code still calls `claude-opus-4-6` with `speed: "fast"`, just as it did in the spring.

Both symptoms fit the removal of fast mode, the quicker and premium-priced option, for Claude Opus 4.6 on June 29, 2026. After that date the Claude API still accepted `speed: "fast"` for that model and returned no error, but it ran the request at standard speed and billed it at standard rates. No exception was raised, so error monitoring had nothing to catch.

The response's `usage.speed` field reports the speed that was really used, so logging it confirms the diagnosis. To get fast mode back, the developer has to migrate the explainer to Claude Opus 4.8.